The Claude Agent SDK supports three ways of running a multi-step task. A single agent works through the steps itself, subagents are workers spawned by a lead agent, and a dynamic workflow is a script executed by the Claude Code runtime. One question separates them: who holds the plan? Claude holds it in the first two, and the script holds it in the third. The workflow option needs Claude Code v2.1.154 or later, which `claude-agent-sdk` 0.2.90 and up bundle.